Parents read aloud from a bedtime-story app while the text is still arriving through a `write_story` tool. The developer wants the story to begin showing right away, and worries that faster delivery will chop words in half on screen.

Fine-grained tool streaming on the Claude API addresses both concerns. With `eager_input_streaming: true` on the tool and streaming enabled on the request, each fragment of the input reaches the client the moment Claude writes it, starting when Claude begins the parameter. Compared with standard buffered streaming, where the API holds and validates each parameter value first, the fragments are typically longer and break mid-word less often.

Strict tools are an exception: their input can still arrive in larger parts or all at once, even with the field on. Unbuffered input is also unvalidated, so the app guards its JSON parse.